**Q: Zoom Meeting SDK signature payload: which fields?**

There are six, according to the Meeting SDK forum-questions reference in the Zoom plugin from Anthropic's knowledge-work-plugins repository: `sdkKey`, `mn`, `role`, `iat`, `exp` and `tokenExp`. The short name `mn` holds the meeting number. Notice that the payload spells it `mn`, while the reference's list of auth inputs calls the same piece of information `meetingNumber`. Using the right payload fields is one of the reference's main points about signatures, which it considers the most common root cause of Meeting SDK problems. The signature itself should be generated server-side only, with the SDK Secret kept out of browser and mobile client code.